**Am I right that Pacific Community Ventures built two separate things with Claude, not just one?**

Yes. The Claude case study on Pacific Community Ventures (PCV), a community lender to small businesses, names two Claude-powered solutions, both built by PCV's own team. The first is AIKKA, a voice survey tool that supports PCV's research centered on workers and business owners. The second is an underwriting co-pilot for the lending side, meant to help the staff who decide on loan applications. The two were at different stages when the case study was written. AIKKA was already running surveys, while the underwriting co-pilot was in early development.